**Retiring standby runners that never get a session**

A standby runner, booted by the `spawn-runner` hook for a pre-warming request in a Claude Code self-hosted environment (Team and Enterprise public beta), may never be given work. It can be told to exit after a number of unused minutes. That number should sit well above boot time, because a replacement follows when `--min-idle` is set, except when the standby was surplus. The flag to pass to standby runners is `--exit-if-unused-min`:

```bash
--exit-if-unused-min 60
```